With an agent defined and an environment on hand, the next step before sending any task is getting a session. Two values describe it. One is a reference object, `{"type": "agent", "id": agent.id, "version": agent.version}`, that identifies the agent and its version. The other is the environment's ID. Python code for Claude Managed Agents (beta) passes them as `agent` and `environment_id` to `client.beta.sessions.create()`:

```python
agent_ref = {"type": "agent", "id": agent.id, "version": agent.version}
session = client.beta.sessions.create(agent=agent_ref, environment_id=environment.id)
```